Requests from proxy-aware clients to local servers skip the filtering proxy on Windows once loopback is open; the clients connect straight to the server. They do so because the sandbox environment then contains `no_proxy=localhost,127.0.0.1,::1`. Only the lower-case name is set, matching the other proxy variables that Anthropic Sandbox Runtime (srt) sets in its alpha Windows support.